**The job ended, but the old messages are still needed**

A data export was last answered with `status: "running"`, the conversation was then compacted, and the export has since delivered its final result. Trimming the history now is a mistake. The request still carries a later result of the call, and without the messages preceding the `compaction` block it fails with a 400 error. Keeping them lets later results through, summary or no summary. The call's state at the block is what matters, not its state today. This rule covers async tools under threshold compaction, `compact_20260112`, on the Claude Messages API.